**Drawing our data-flow map. With our own bucket on an EFS workspace, can I show all of the data landing there?**

Not all of it. An Enterprise Frontier Safeguards (EFS) workspace on Claude Platform has two exceptions that belong on the map.

Batches are the first. Anthropic stores batch prompts and responses outside your bucket. The exception to that is an organization with Legacy Zero Data Retention (ZDR), where the workspace refuses new batches instead.

The second is tied to setup. Until the bucket change takes effect, Sealed Safety Data might go to Anthropic-managed storage. For that reason, confirm that the change took effect before you send real traffic to the workspace.